A mobile developer named Tomás keeps three branches checked out side by side as git worktrees, which are separate working directories attached to one repository. He approves his test command in one of them, chooses to always allow it, and wonders whether he must repeat that approval in the other two or in tomorrow's session.

From Claude Code 2.1.211 on, he should not have to. That release changed "always allow" permission rules so that they are saved at the repository root. Because the rule is stored there, an approval granted inside a git worktree persists across sessions and across worktrees.

Tomás needs only to run Claude Code 2.1.211 or later and pick "always allow" once in any worktree. The approval then carries over to his later sessions and to the repository's other worktrees.